**Q: Our gateway only proxies `/v1/messages`. Is that enough for the Managed Agents version of the commerce-agents shopping or merchant agent?**

It isn't. A gateway that fronts only `/v1/messages` does not serve the Managed Agents path in commerce-agents. The gateway at `ANTHROPIC_API_URL` must proxy `/v1/skills`, which is multipart, and `/v1/agents`. Your host application needs more: `/v1/environments`, `/v1/sessions` and the session event stream have to pass through as well. The proxy must also leave the `anthropic-beta` headers intact.